**Building the URL for a memory store on Amazon Bedrock**

Two values vary in the URL that fetches a Managed Agents memory store (a named container of agent memories) from the beta API on Amazon Bedrock: the AWS region and the store's ID. In Anthropic's curl example, the ID closes the path `/anthropic/v1/memory_stores/$MEMORY_STORE_ID`. The region sits inside the hostname, between `bedrock.` and `.amazonaws.com`, which makes the host `https://bedrock.$AWS_REGION.amazonaws.com`.

```
https://bedrock.$AWS_REGION.amazonaws.com/anthropic/v1/memory_stores/$MEMORY_STORE_ID
```